The breached link to a hardware store co-op's pricing server is closed, and the administrator wants to press on with cleanup. The developer asks her to pause for two questions.

After a compromised Claude Enterprise MCP tunnel is archived, either of these situations requires checking each tunnel before continuing:

1. An Owner's account could be compromised too. Secure that account first.
2. A cluster or host could be exposed, and the tunnel's page showed "Use connect tokens for this tunnel" or a **Beta token**.

The co-op's host may have been exposed and the page showed a **Beta token**, so the second situation applies. It carries an extra rule: if a tunnel to be checked is on a release before 3.0.0, ask the Anthropic account team for the check, and revoke no certificate until then.